A finance student is checking how a company's cost of capital gets laid out in a valuation workbook and wants a clear order for the inputs. Anthropic's dcf-model skill, found in the model-builder agent plugin of the financial-services GitHub repository, gives a template for the WACC (weighted average cost of capital) sheet in four blocks.

Cost of equity comes first, with the risk-free rate (10-year Treasury), beta (5-year monthly) and the equity risk premium as inputs. Cost of debt follows, listing credit rating, pre-tax cost of debt, tax rate and after-tax cost of debt. The third block is capital structure, running from stock price and shares outstanding through market capitalization and net debt to enterprise value. The last block is the WACC calculation, with Weight, Cost and Contribution columns for an Equity row and a Debt row, followed by the final WACC.